`config.cloud.networking.limited` describes the limited network policy in the `anthropic_beta_environment` data source of the Anthropic Terraform provider (public beta). It has three read-only attributes. `allowed_hosts` is a List of String specifying the domains the container can reach. `allow_mcp_servers` and `allow_package_managers` are Booleans that permit additional outbound access beyond that list.

```text
allow_mcp_servers       (Boolean)
allow_package_managers  (Boolean)
allowed_hosts           (List of String)
```